`anthropic_beta_bedrock_memory_store` is a resource in the Anthropic Terraform provider, which is published at the source address `anthropics/anthropic` and is in public beta. The resource manages a `memory_store` on Amazon Bedrock. A memory store is a named container for agent memories, and it is attached to a session through `resources[]`. Because the provider is beta pre-release software, later releases may bring breaking changes that require updates to a configuration.